Wanting to study failures is no reason to stack an eval's train set with them. With a randomly drawn split, the hillclimb analyzer (the step that proposes fixes each round) remains free to concentrate on whichever train cases fail. To confirm that the draw gave comparable halves for your Claude API eval, see whether train and held-out means differ by more than noise at baseline, and draw again before the first round if so. This is the train/test agreement check at baseline.